**Can I run two of my skills from a single message in Claude Code? I have one that writes tests and one that fixes issues.**

Yes, when you type at the Claude Code prompt in your terminal. Put the skill names one after another at the start of the message:

```
/write-tests /fix-issue 123
```

Claude Code loads both skills and passes the trailing text `123` to each of them as `$ARGUMENTS`, the placeholder that a skill's `SKILL.md` uses to receive its input.

Stacking is limited to the terminal prompt. Through the Agent SDK or `claude -p`, Claude Code loads only the first skill and treats the rest of the line as its arguments. There, the same line would load `/write-tests` alone, with `/fix-issue 123` as its argument text.